# `Cross-matter context:` off and on, compared

The corporate-legal plugin in Anthropic's claude-for-legal repository stores each client matter in a separate folder under `matters/`. A flag named `Cross-matter context:` in the practice-level CLAUDE.md governs whether a skill may read beyond the matter it is working in. The plugin's `matter-workspace` skill sets out the two states.

| | `off` | `on` |
|---|---|---|
| Default setting? | Yes | No |
| Reading another matter's folder | Never | Only when the user explicitly asks |
| Without a cross-matter request | No other matter's files are read | Only the active matter is loaded |

With the flag `off`, the instruction is that a skill working in matter A never reads files in `matters/B/` for any other `B`. The skill calls this "the confidentiality guarantee the setting exists to provide."

Turning the flag `on` permits cross-folder reading without making it routine. The user has to request it, as in "compare our position on liability caps across the last five vendor matters". Absent a request for a cross-matter view, the default remains to load the active matter alone.

Individual matters can carry their own note on the question. When a matter's confidentiality level is heightened or clean-team, the "Notes on confidentiality" part of its `matter.md` records the reason for that level, who may see the files, and whether cross-matter context is permissible even if globally on.

In both states, `matter-workspace` makes no judgment about whether cross-matter access is appropriate; it reads the flag and obeys. Its part in writing is similarly narrow. It does not auto-route outputs: it tells a substantive skill which folder is active, and that skill decides where to write and what goes there.